**Claude Code v2.1.347 and effort changes on cloud providers and gateways**

Claude Code v2.1.347 is the minimum version for keeping the prompt cache across an effort level change on Amazon Bedrock, Google Cloud's Agent Platform, or a Claude apps gateway. The requirement covers Fable 5.1 and later, Opus 5.5 and later, Sonnet 5.5 and later, and Haiku 5.5. If `CLAUDE_CODE_DISABLE_EXPERIMENTAL_BETAS` is set or the organization has a HIPAA configuration, the request after an effort change has no cache hits.